**Permission policy values in Claude Managed Agents**

*Is tool approval in Managed Agents just on or off?*

No, there are three settings. A permission policy in Claude Managed Agents (beta) governs whether a tool call can run, and its type is one of these:

- `auto`: the server makes the determination for each call. It allows the call, denies it, or asks you.
- `always_ask`: every call waits until you approve it.
- `always_allow`: calls run with no check.

So `always_ask` and `always_allow` are the fixed extremes, while `auto` has three possible outcomes per call. The value goes in the `type` field of a `permission_policy` object, as in this Python fragment:

```python
"permission_policy": {"type": "always_ask"}
```